**Q: A coworker told me QuickDesign's MCP server isn't limited to Claude and can be used from ChatGPT as well. True?**

Your coworker is right, going by the quickdesign skill's MCP reference. It lists "Can I do this from ChatGPT?" among the questions that should lead Claude to suggest the MCP path, and it answers that MCP works there too. The reason it gives is that most MCP-aware clients support OAuth, the login-and-consent flow that QuickDesign's server uses. The server is a Remote HTTP MCP endpoint at `https://app.quickdesign.io/api/mcp`, described as working in claude.ai, Claude Desktop's connector UI and any other MCP-aware client, with no local binary required. The step-by-step connection flow that the reference spells out is the one for claude.ai.